Seating 180 wedding guests means juggling feuds, plus-ones and table sizes. The developer of an event-planning app in Rust wants Claude Opus 5.6 to work hard on the layout and to show the planner a digest of its reasoning.

Two Claude API settings combine for this. Adaptive thinking, with a summarized display mode, goes in `thinking`. The effort level goes in `output_config`. The beta Rust SDK has a setter for each, and they chain:

```rust
use anthropic::types::messages::{
    EffortLevel, OutputConfig, ThinkingConfigAdaptive, ThinkingDisplayMode,
};

let params = params
    .thinking(ThinkingConfigAdaptive::new().display(ThinkingDisplayMode::Summarized))
    .output_config(OutputConfig::new().effort(EffortLevel::High));
let message = client.messages().create(params).await?;
```

Here `params` is a `MessageCreateParams` created for `claude-opus-5-6`. The digest arrives in `ContentBlock::Thinking` entries of `message.content`. Accepted thinking and effort settings depend on the model, so they need rechecking if the app changes its model ID.